# Questions and Answers About `user.interrupt` in Claude Managed Agents

`user.interrupt` is the event a client sends to `POST /v1/sessions/{id}/events` to halt a running agent. These answers cover its reach and its traces in the event list.

**My session has several threads. Which ones does a plain interrupt stop?**
All of those that are not archived, and the primary thread is among them. Leaving out `session_thread_id` does not narrow the interrupt to the primary thread.

**How do I stop a single subagent and leave the others working?**
Name its thread by passing `session_thread_id`. In TypeScript:

```ts
await client.beta.sessions.events.send(sessionId, {
  events: [{ type: 'user.interrupt', session_thread_id: threadId }],
});
```

**Why does the interrupt in my event list have a blank ID?**
In the current implementation, interrupt events may have empty IDs. Find the event by its `processed_at` timestamp and by the IDs of the events before and after it.

**I sent an interrupt, got no error, and cannot find it at all. Where is it?**
Check whether the session was paused at its budget, the spending cap set at creation. When all threads are paused at the cap and the session is idle with `stop_reason: budget_reached`, the platform accepts an interrupt and ignores it. The event is never persisted, so no timestamp search will turn it up, and the session's state is unchanged.

**Can I cancel a dynamic workflow run that way?**
Not at the cap. The budget has already paused the open runs, and an interrupt there ends none of them. Each paused run received `workflow_run.status_idle`, and it receives `workflow_run.status_running` when it resumes. Raising or removing the budget is what lets the work continue.